# Worked example: a state-court subpoena and thin search results

Suppose in-house counsel runs `/subpoena-triage`, a skill in the `litigation-legal` plugin of Anthropic's claude-for-legal repository, on a document subpoena from a state court. The configured research tool is CourtListener.

**Research comes first.** Step 0 of the skill tells Claude to research the forum's rule of civil procedure and the subpoena type before any analysis. A federal forum would mean FRCP 45; here the state equivalent applies. Claude is to identify place-of-compliance limits, objection deadlines, privilege-log requirements and who bears costs, cite with pinpoint references, and verify currency, since rules and local variants change. The skill warns that objection deadlines often run from the earlier of the compliance date or a fixed number of days after service.

**The search comes back nearly empty.** The "No silent supplement" rule now applies. With few or no results for the rule, variant or pinpoint, Claude is told to report what it found and stop, without filling the gap from web search or model knowledge unasked. The skill scripts the message:

> "The search returned [N] results from [tool]. Coverage appears thin for [rule / forum / variant]. Options: (1) broaden the search query, (2) try a different research tool, (3) search the web — results will be tagged `[web search — verify]` and should be checked against a primary source before relying, or (4) stop here. Which would you like?"

The choice belongs to the lawyer.

**Counsel picks option 3.** The triage then carries mixed tags. Citations retrieved from the research tool are marked `[CourtListener]`, web results `[web search — verify]`, and citations the user supplied, such as those in the subpoena, `[user provided]`. The skill forbids stripping or collapsing these tags and says the `verify` ones carry higher fabrication risk and should be checked first.